**Q: Can my C# WinForms app just call the Zoom Video SDK for Windows directly?**

No. The Zoom Video SDK is native C++, so a C# WinForms app needs a C++/CLI bridge between it and the SDK. C++/CLI is the C++ dialect used for the wrapper, which handles both native and managed (.NET) types. The UI Integration Guide for Zoom Video SDK Windows, part of the Zoom plugin in the anthropics/knowledge-work-plugins repository, describes three layers for the WinForms option:

1. The C# WinForms app, in `MainForm.cs`
2. The C++/CLI wrapper, `ZoomSDKManager`
3. The native C++ SDK, `videosdk.dll`

Communication runs both ways between neighboring layers, and the form reaches the SDK only through the wrapper. In the same guide, a native Win32 app needs no wrapper.